**Works on my machine! I see my MCP App on Claude's Artifacts page, but people who installed my connector from its Community listing say there's nothing there. Why?**

Seeing the app while you test doesn't mean that others see it. If you added your server by URL and the same server also has a Community listing, the two installs are treated differently. You keep the entry point, the mark that lets Claude list the app on the **Artifacts** page, on the connector that you added by URL. People who install the Community listing have no entry point.

Only Verified directory connectors and custom connectors can have entry points, so the listing would need to move from Community to Verified. Meanwhile, those users open the app by asking Claude for it in a conversation.